P-384 support for Claude API traffic is added on top of a TLS configuration, with nothing taken away. Enable TLS 1.3 (recommended) or the P-384 curve `secp384r1`, and leave the current TLS versions and curves switched on, since removing them can break connections. Location matters as well: when requests travel through a proxy or gateway, the change belongs on that component's outgoing connections. The work is prompted by the certificates of `api.anthropic.com`, `platform.claude.com`, and `claude.ai` changing to P-384 keys.